**Two changes for one new server, one place to write them**

A server being added to a Claude Enterprise MCP tunnel might call for both `upstream.allowed_ips` and `upstream.tls.ca_file`. Since each dot marks a level of nesting, both end up beneath the same `upstream` key, and if the configuration has that key already, you extend it. Preserve everything there that existing servers depend on, because routes don't get separate copies. These are the shared proxy settings, edited in `config/mcp-proxy.yaml` for Docker Compose and under `gateway.config` when you use chart values.